Skipping the analyzer subagent and writing a change by hand does not relax the standard for a round of eval hill-climbing on a Claude-powered app. Whoever authors the change, its expected effect has to exceed the eval's noise floor, the size of score movement that chance alone produces. Only an explicitly named request from the user overrides this: it gets its round anyway, with a note in the status message when the effect looks too small to measure. This is the rule of spending a round only on a change the eval can see.